**Code review: onboarding notes updated for Claude Code 2.1.275**

A pull request revised a team's setup notes after Claude Code 2.1.275 shipped on September 17, 2026. The proposed text had three snippets.

```
/plugin install <plugin> --marketplace <source>
```

**Comment 1.** Approved. The `--marketplace` form arrived in this release and offered to add the marketplace before installing the plugin, so the notes can name both in one command.

**Comment 2.** The notes say our npm-sourced plugin finishes its setup in an install script. Please remove that claim. Version 2.1.275 changed npm-sourced plugins to be fetched with `npm pack --ignore-scripts` and integrity-verified, which meant install scripts in the package no longer ran.

```
syncClaudeAiPlugins: false
```

**Comment 3.** The accompanying sentence says this turns off all account syncing, which is wrong. The release started syncing both the skills and the plugins enabled on a claude.ai account to terminal sessions signed in with it. This line opts out of plugins only. Skills have a separate opt-out, `syncClaudeAiSkills: false`.

```
claude --system-prompt "You review changes to our billing service.
Follow the team style rules.
__SYSTEM_PROMPT_DYNAMIC_BOUNDARY__
Current ticket: rename the invoice helper."
```

**Comment 4.** The placement is right. For a `--system-prompt` containing a `__SYSTEM_PROMPT_DYNAMIC_BOUNDARY__` line, 2.1.275 began caching the text above the line globally. The SDK's array form already worked that way. Our fixed reviewer instructions sit above the boundary and the per-ticket text sits below it, so keep that order.